**What values show up in `product` on project analytics rows?**

*Writing a parser for `GET /v1/organizations/analytics/projects`. Want a strict enum for `product`. What are the options?*

Get Project Usage in the Claude API currently uses two values: `claude_code`, and `chat_cowork_unified`, which stands for Chat and Cowork unified. A strict enum is risky for two reasons. First, the field is omitted when the product is not known, so your parser has to accept rows without it. Second, more values may be added, so a string you don't recognize should not crash your code. The field describes the product that the project's usage bills under. Calling the endpoint requires a Claude Enterprise plan and an API key with the `read:analytics` scope.